**Should our error handler discard the reply when cache diagnostics says `unavailable`?**

Keep the reply. On the Claude API, a `cache_miss_reason.type` of `unavailable` describes the diagnostic comparison with your previous request, and the request itself was processed normally. The API simply had no diagnostic information to give.

One cause is a very long conversation in which the divergence lies beyond the comparison horizon. Another is a changed prompt-affecting parameter, such as `tool_choice` or `thinking`, while `model`, `system` and `tools` match. Log the result instead of treating it as an error, and hold those parameters constant. If `unavailable` persists, switch to the manual troubleshooting checks for prompt caching.